Section 8.3, "Adverse Events and Serious Adverse Events", is part of `FDA-Clinical-Protocol-Template.md`, the FDA clinical protocol template included in the clinical-trial-protocol skill of Anthropic's anthropics/healthcare GitHub repository. The heading itself stays empty. Its instruction reads: "No text is to be entered in this section; rather it should be included under the relevant subheadings below." Protocol authors write the content in subsections, among them 8.3.1 Definition of Adverse Events (AE) and 8.3.2 Definition of Serious Adverse Events (SAE).